**Keeping instructions consistent across a complex workflow with MCP**

Some workflows are complex enough that the AI model needs correctly structured instructions on every run, even though details such as the target document change. The Model Context Protocol (MCP) handles this by letting a server define the messages once, with variables for the parts that differ, and letting clients reuse them with their own values. These reusable, parameterized message sets are MCP prompts.